**steady and the test suite of anthropic-sdk-ruby**

steady (github.com/dgellow/steady) is the mock server that the anthropics/anthropic-sdk-ruby repository links to for testing. Most tests of the Anthropic SDK for Ruby require such a mock server, set up against the OpenAPI spec, before they can run. CONTRIBUTING.md gives one command for the mock server and another for the tests:

```sh
$ ./scripts/mock
```

```bash
$ bundle exec rake test
```